A worker's idle limit, 60 seconds by default, is one of two triggers for the final memory sync in self-hosted Claude Managed Agents sandboxes (beta). The other trigger is the session ending. In either case the worker syncs the session's memory stores one last time and afterward deletes the store directories that it created. This last sync is allowed up to 60 seconds. Any change that hasn't been uploaded when that time runs out is lost.